**People on my team keep talking about "skills" in Claude Code and I nod along. I don't know what they are, where they're stored, or how Claude decides to use one. Where should a beginner start?**

Start with "Introduction to agent skills" on Claude Academy. Its first learning goal matches your three questions: after the course you can explain what skills are, where they live, and how Claude Code matches them to requests. The short version is that a skill is guidance written down once, in a SKILL.md file, in a place Claude Code reads automatically when a request matches. The course takes about 1 hour.